Two engineers at a podcast show-notes service disagree in code review. One followed Claude Platform's general "Refusals and fallback" guidance. The other points out that their requests to claude-haiku-5-5 now enable Resumable Messages (beta, header `resumption-2026-10-08`), which has its own refusal rules.

The second engineer is right about precedence. For a request that enables Resumable Messages, its refusal rules apply in two situations. The first is a response that ends in a `refusal` stop. The second is a request that uses server-side fallback, where a fallback model steps in after a refusal. Wherever the two sets of guidance differ, the Resumable Messages rules win.

In practice, their handler should read `stop_details.resumption` at a `refusal` stop and use the resumption token, which replaces the fallback credit token.